Claude Fable 5.2 and Claude Mythos 5.2 enforce the preserved-thinking prefix check on every account. The check tests whether the conversation before a replayed thinking block is unchanged. An edited history returns a 400 with `prefix_mismatch_behavior` in `"error"` mode and also with the field unset; on the Claude API, Claude Fable 5.2 was observed doing so with or without the beta header. Record-only mode, where an unset field yields a `thinking_mismatch_allowed` entry, is not available on either model. On Claude Fable 5.1, a 400 is possible but not certain.